**Tracing a requester entry back to its connector**

A script that merges the requester lists of several directory connectors can still tell which Connector Request each row came from, because every entry repeats the `mcpd_`-prefixed ID of the connector. That ID matches `directory_connector.id` on Connector Requests, and on a requester entry it is stored in the `directory_connector_id` field. The entries come from List Connector Request Requesters, the Claude API endpoint that lists who asked for one connector. It is a beta for Claude Enterprise only, is unavailable with HIPAA readiness enabled, and returns `404` unless `anthropic-beta: ce-connectors-2026-09-16` is sent.